**Q: I found examples/run1-webshop/ONCALL.md in Anthropic's oncall-kit repo. Are those numbers from a real shop? Can I treat them as recommended thresholds?**

No. That file in the GitHub repository anthropics/oncall-kit is marked as a fictional example artifact. It shows what a standing on-call policy looks like once it has been filled in, using an invented web shop whose checkout and payments on-call runs in `#checkout-oncall`. The thresholds, team names such as @risk-eng and dates such as 2026-06-02 only illustrate the format. The example run deliberately avoids CI as its subject, so as to demonstrate that the kit discovers a team's own failure classes rather than assuming the ones a CI system would have.